**Q: I'm writing an on-call runbook. What conditions trigger `linked_organization_spend_limit_reached`?**

Three do, and they share this single code in the Linked billing beta of Claude Platform OAuth:

- The customer's spend through your app has reached their cap.
- The customer's Claude organization has reached its own monthly spend limit.
- No credit on the customer's account can pay for the request.

Note in the runbook that checking the cap alone isn't enough, since the organization's monthly limit or its credit can produce the same refusal. On `/v1/messages`, the code appears in `error.details.error_code`. The Claude API refuses these customer-billed requests and doesn't move the charge to you.